The QuanterLab plugin, found in the Claude marketplace, lists three functions besides testing trading rules. It can scan an index for candidates, it can run strategies the user has already saved, and it can follow one strategy as a simulated paper trade. According to the listing, each of these actions goes through the user's QuanterLab account.